This morning's release of a wedding seating planner on `claude-opus-5-5` edited a tool definition, and ongoing chats began failing with the Claude API 400 "The block is bound to a different conversation". The developer wonders whether rolling back will be enough.

For a recent change, undoing it is a valid route. The error comes from the preserved-thinking prefix check, which rejects a `thinking` block when content before it has changed. Restoring what the code altered, here the earlier `tools`, makes thinking from before the release valid again.

One catch remains: any thinking Claude produced since the release now fails. The developer either removes those newer blocks or keeps sending `thinking.block_binding.prefix_mismatch_behavior` set to `"drop_block"`, with `type` as `"adaptive"` and the beta header `anthropic-beta: thinking-binding-controls-2026-08-01`, on every later request. That setting discards invalid thinking and can cost more.